# The Building Blocks of Claude Cowork

Claude Cowork is Anthropic's product for delegating multi-step knowledge work. A user describes a task, supplies context and tools, and comes back to a finished deliverable such as a formatted document or a piece of synthesized research. It is available on the paid Claude plans (Pro, Max, Ultra, Team, and Enterprise). Six capabilities make up most of what a new user needs to understand.

**File access** sets where Claude works on the user's machine. The user selects which folders Cowork can read from and write to, and finished work is delivered directly back to those folders. Working with local files requires the Claude Desktop app.

**Connectors** link the user's apps and services to Claude. Through a connector, Claude can both retrieve data from a service and take actions inside it.

**Skills** are instruction sets. Claude loads them dynamically to improve its performance on specialized tasks. A connector gives Claude a place to act, while a skill gives it instructions for doing a particular kind of work.

**Plugins** are bundles that package skills, connectors, and subagents together. Members of an organization get them through that organization's private marketplace.

**Scheduled tasks** run either on demand or automatically, on a cadence that the user chooses.

**Projects** group related tasks into workspaces, and each workspace has its own files, context, and memory.

These pieces combine in ordinary work. An analyst might keep all reporting tasks in one project, pull data through a connector, rely on a skill for the report's structure, schedule the task to recur, and find each finished report in the folder she selected.